**A data analysis that starts by installing a library**

An agent in Claude Managed Agents is asked to chart a dataset, and its first step is to install a plotting package from the shell. The environment uses `limited` networking, the preferred choice, which permits only what has been opened up. Moving to `unrestricted` is not needed for this, as package installation has a dedicated allowance. Put `allow_package_managers: true` in the environment's networking settings.